Several Claude Code features have their own off switch in settings. To take auto mode out of the permission mode cycle, use `disableAutoMode`. Agent view and background agents go off together under `disableAgentView`. Bundled workflows go off along with bundled skills under `disableBundledSkills`. Registration of the `claude-cli://` handler is prevented by `disableDeepLinkRegistration`. All four are accepted in `~/.claude/settings.json`, `.claude/settings.json`, `.claude/settings.local.json` and the managed settings an organization deploys.